**Listing members who hold any of several roles**

One Claude API request can return everyone who holds any role from a chosen set, because repeated role values are combined with OR: a user matches if their `role` equals at least one of them. Which values are allowed varies, since Console and API organizations accept a different set from Claude Enterprise organizations. The filter is the array parameter `roles[]` on `GET /v1/organizations/users`, the beta List Users endpoint.